A customer service manager sees a late job on the morning page and asks which customer promise it puts at risk. He also wonders whether items that were checked and found fine inflate the problem count.

They do not. In the morning-plant-pulse skill of Anthropic's Claude for Manufacturing plugin, the `data_problems` key of `pulse_model.json` supplies the numbered table from `numbered` and its total from `count`. `checked_nothing_wrong` is a separate block, never numbered and never counted.

The late job sits under `exceptions`, whose items are late job, machine down, quality hold and one-sided contradicted. When an item's `commitment_impact` is null, the skill tells Claude to trace it through `sales_order`. When `so_link` is false, the skill has Claude say once, with the count, "commitment impact not traceable: no work order to sales order link in the ERP".